**Ubuntu box, no Homebrew. Install `ant`?**

Use the install script. It covers Linux, macOS and Windows Subsystem for Linux (WSL), so it fits your machine:

```bash
curl -fsSL https://platform.claude.com/install/ant.sh | sh
```

That command installs `ant`, the command-line tool for Claude Platform, which you can use to sign in and to send requests to the Claude API. Homebrew is offered as the route for macOS, so you lose nothing by lacking it on Linux. Colleagues on a Mac can pick either the script above or this:

```bash
brew install anthropics/tap/ant
```

Once the CLI is in place, `ant auth login` signs you in.